A field-service app lets technicians chat with Claude from basements and rooftops, where connections drop often. Replies sometimes cut off halfway, and the developer isn't sure whether to resend the short request or upload the whole chat.

The app uses message threads (beta on the Claude Messages API, header `message-threads-2026-08-12`), in which a continue request carries only new messages plus `previous_message_id`. When a continue stream breaks before `message_stop`, the first step is to send that same continue request again, unchanged.

The retry may come back as a 400 with the error code `thread_already_continued` or `thread_continue_in_flight`. Either code calls for a replay: take the full conversation from the app's own copy and send it, with `system` and `tools`, in a new request carrying `"thread": {"type": "create"}`.